**Q: Our uploads stay below Zoom Scribe's fast-mode limits, so the browser will always get its transcript back without timing out, right?**

Not necessarily. Fast mode in Zoom AI Services Scribe is a synchronous transcription call for one file:

```
POST /aiservices/scribe/transcribe
```

Its formal API limits are `100 MB` and `2 hours`. The `scribe` skill in the partner-built Zoom plugin for Claude warns, however, that hosted browser flows can still time out before the upstream response returns. Staying inside the limits therefore does not rule out a timeout. In the skill's deployed-sample observations, some browser requests of about 59.2 MB surfaced as a frontend `504` while backend logs later showed `200`.